Billing under Linked billing, a Claude Platform OAuth beta feature, becomes possible after two steps. The customer approves the developer's OAuth app on `auth.claude.com`, and the product's back end exchanges the resulting one-time code for the connection's ID and OAuth tokens. From then on, Anthropic can bill the customer's Claude organization for the requests that the back end makes on that customer's behalf.